**`403`, `500`, or an in-stream error in place of the rejection**

A status such as `403` or `500`, or an error inside a response stream that started with `200`, leaves a conversation stuck when an LLM gateway returns it in place of the provider's thinking-block rejection. In Claude Desktop on 3P, version 18.19841.1 or later, the user sees the error, and every later message in that conversation fails the same way. This covers any status code other than `400` or `422`. The underlying rejection occurs on models with preserved thinking.